**We're new to this plugin. Is there anything that makes the intake process stop outright, and if so, is the inquiry dead at that point?**

Three violations, called hard disqualifiers, stop the automated sequence in the Claude for Manufacturing `customer-inquiry-intake` skill: the job needs the wrong process entirely, the part is outside the plant's size envelope, or it requires a certification the plant does not hold. A violation qualifies only when it can be determined from stated facts. In those cases the skill returns a no-bid recommendation with the specific reason, and it does so before any questions for the customer are drafted.

The inquiry is not dead, though. What stops is the sequence. The estimator can override the recommendation and proceed, the inquiry remains open, and nothing about it gets cancelled or closed.